**Sharing folders and links across Cowork conversations**

A user with a folder of meeting notes and deliverables for an account may want all Claude Cowork conversations about that account to work from the same material. Inside a project, Cowork's workspace for a stream of work, the user can add that folder, further folders or links, and each of the project's conversations can then reach them. These working materials are known as the project's context.